**Tool definitions as wrappers in the Claude TypeScript tool runner**

A tool definition in a real application is a short wrapper around a function that the codebase already contains. Hardcoded data, such as a fixed weather string, suits a demo only. With the tool runner, the beta loop handler in the Claude TypeScript SDK, every existing function gets its own definition and its own Zod schema describing the input (Zod 3.25.0 or later). In production, `getWeather` below would call a weather service.

```typescript
import { betaZodTool } from "@anthropic-ai/sdk/helpers/beta/zod";
import { z } from "zod";

const weatherTool = betaZodTool({
  name: "get_weather",
  description: "Get today's current weather for a city.",
  inputSchema: z.object({
    city: z.string().describe("The city to check"),
  }),
  run: async ({ city }) => getWeather(city),
});
```